Two groups of Messages API developers meet the same rule from different sides when adopting Claude Sonnet 5.6. Those leaving Claude Sonnet 4.6, Claude Sonnet 4.5, Claude Sonnet 4 or Claude Haiku 4.5 find thinking active even in requests that never mention it. Those leaving Claude Sonnet 5.5, Claude Sonnet 5 or Claude Haiku 5.5 find that switching it off returns a 400 error. Valid requests either omit `thinking` or set its type to `"adaptive"`, because thinking on Claude Sonnet 5.6 is always on.